**Q: Since the MCP tutorial client is written in Kotlin, I assume it only talks to JVM servers. My server is in Python. Do I have to port it?**

No port is needed. The Model Context Protocol (MCP) Kotlin tutorial client takes a server path as its argument, and that path can point to a `.jar` (JVM server), a `.py` file (Python server) or a `.js` file such as `build/index.js` (Node server). Build the client with `./gradlew build`, then run the resulting JAR with your server's path:

```bash
./gradlew build

java -jar build/libs/kotlin-mcp-client-0.1.0-all.jar path/to/server.jar
java -jar build/libs/kotlin-mcp-client-0.1.0-all.jar path/to/server.py
java -jar build/libs/kotlin-mcp-client-0.1.0-all.jar path/to/build/index.js
```

You can also launch the client directly through Gradle, passing the server path in `--args`:

```bash
./gradlew run --args="path/to/server.jar"
```